A contractor reviewing a rebuilt inventory job saw a dozen new test runs that all ended with the word COMPLETED on both sides. He asked whether that showed the two versions agreed.

Under the rules of `/code-modernization:modernize-verify` in the Code Modernization plugin, it does not. A fresh input, one that development never used, counts only through a non-empty output that differs from every development output. Status lines such as COMPLETED repeat by nature and do not count. The inputs have to produce real output, such as records or reports, that can be compared.

Once the outputs are saved and listed in `fresh-cases.json`, Claude compares them with this command, where `$system` is the system's name:

```
python3 "${CLAUDE_PLUGIN_ROOT}/scripts/compare.py" analysis/$system/equivalence/fresh-cases.json --out analysis/$system/equivalence/FRESH_EQUIVALENCE.json
```